Rocket Money's Rowan team is a group of about 23 people, 10 of them engineers. They write the code for Rowan, the company's financial agent, with Claude Code, using primarily Opus with Fable in the mix as well. The resulting velocity lets the group own and improve many specialized subagents at once and has given it capacity to expand what Rowan can do.